**Self-test: five Delete project results to interpret**

Each exercise describes a call to Delete project, the Compliance API endpoint with which a Claude Enterprise organization removes a project, here one in the new projects experience. Answer before reading on.

**1. The response is a 502 with the header `x-should-retry: false`. Repeat the call?**
No. That header is evaluated first and forbids a repeat, even though a 5xx or a 429 would otherwise be retried.

**2. The response is a 429 with `retry-after: 30` and no `x-should-retry: false`. What next?**
Wait 30 seconds or longer, then send the call again. Should another 429 follow, back off. A timeout or a 5xx without that header is handled more simply: repeat with backoff.

**3. A project holds 6,200 sessions and the response is 409 Conflict. Is its size a possible cause?**
Yes. A project with more than 5,000 sessions can be refused with 409. A session that blocks the delete gives the same status, for example the session of a thread connected to the owner's computer.

**4. A blocking session caused a 409. How many sessions were deleted?**
None. The call deleted nothing. Compare a 429, or a 503 lacking an error code: either can come back when some sessions are already gone.

**5. The response is 200. One of the project's sessions published an artifact last month. Is the artifact gone?**
No. The 200 shows that the project is gone, but artifacts that its sessions published remain.